**The Verification Portal never brought up PHI while I was getting set up for EFS. Did I get to skip that part?**

No. Access to Enterprise Frontier Safeguards (EFS), a beta feature on Claude Platform on AWS, still requires Anthropic's record that your organization doesn't process protected health information (PHI). The record can be added in two ways. When the portal asks about PHI, you follow its prompts. When it doesn't ask, as in your case, you ask your Anthropic account team to add the record.

Before you ask, know that the record rules out HIPAA readiness for the organization. And if your company has both a Business Associate Agreement and Legacy Zero Data Retention, don't request it for your current organization; use EFS in a new one.